**Decision guide: which signal reports limits, cost and model changes?**

The Claude Agent SDK for TypeScript exposes several separate signals about usage and models. Pick by the question being asked.

| Question | Use | Added in |
|---|---|---|
| Does this rate limit require credits? | `errorCode`, `canUserPurchaseCredits` and `hasChargeableSavedPaymentMethod` on `SDKRateLimitInfo` | 0.3.181 |
| Is this a per-model weekly usage limit? | The `seven_day_overage_included` value of `SDKRateLimitInfo.rateLimitType` | 0.3.191 |
| How much of each per-model weekly window is used, and when does it reset? | The `model_scoped` array in the usage response | 0.3.191 |
| What has this session cost? | `usage_EXPERIMENTAL_MAY_CHANGE_DO_NOT_RELY_ON_THIS_API_YET()` on `Query` | 0.3.169 |
| Did the session fall back to another model, and why? | The `system/model_fallback` message and its `trigger` field | All triggers in 0.3.174 |

The usage method needs caution. Besides session cost it returns plan rate-limit and local usage-behaviors data in structured form, but it is experimental, may change, and should not yet be relied on.

Fallback reporting widened in 0.3.174. SDK consumers began receiving `system/model_fallback` for `overloaded`, `server_error` and `last_resort` as well as for `model_not_found` and `permission_denied`. The values `server_error` and `last_resort` were new to the `trigger` field in that release, so a handler written earlier needs cases for them.

Code that lists models by name in a dashboard should also account for 0.3.170, which added the `claude-fable-5` model and the `fable` alias to the SDK's model types.